**Decision guide: model and setup for lesson materials in Claude**

Two choices come before adapting a textbook page in Claude Cowork: which model does the work, and whether the work lives in a project.

**Which model?**

| Your task | Model family |
|---|---|
| A fast answer or a simple rewrite | Haiku, the quick option |
| Drafting, planning, or back-and-forth on a lesson idea | Sonnet, the everyday choice |
| Close reading that ends in a finished file | Opus |

Building a slide deck and handouts at several reading levels from a photographed page belongs in the last row, since it starts from a dense page image and ends in a set of documents. Set the model picker to Opus 5.5 for it. With file creation, the deck arrives as a real .pptx file and the handouts as real .docx files.

**One conversation or a project?**

For a single lesson, a conversation covers the job: attach the page and standards, then state your rules for each version. The cost appears with the second lesson, because without a project you upload files and restate the rules in every new conversation.

For more than one lesson, use a project. The standards and version rules are written once into project instructions, and the unit's pages stay in the project's files. One short prompt then produces the full set of files for any page in the unit.

**How should files get into the project?**

Drag them in. If you use the desktop app, there is a second option: point the project at the unit's folder, and Claude reads the files from your computer.